**My Slack server is in `.mcp.json`. The regulatory-legal setup won't give it a checkmark on that basis alone, will it?**

Right, it won't. The cold-start-interview skill of the regulatory-legal plugin (`anthropics/claude-for-legal`) separates two states. A connector listed in `.mcp.json` is merely "available," while one that is actually responding is "connected." The skill warns that confusing the two destroys trust. Claude is told to test the connection where it can by calling a simple MCP tool, such as a list or a search, and to report ✓ only when that call returns successfully. Configuration by itself never earns a ✓, so your Slack entry needs to pass a live test first.